**Building reliable, self-correcting Claude agents**

An agent that corrects itself and copes gracefully with unexpected results needs to notice problems as they arise. In a Claude agent, that ability comes from steps in which Claude looks at what its actions produced. Those steps surface errors early in the workflow and help make sure the finished output is what was expected, so the system is more reliable overall. Developers get these properties by building in environment inspection.